HR teams that want to turn workforce data into a report showing trends, risks and opportunities have a dedicated skill in Anthropic's GitHub repository anthropics/knowledge-work-plugins. It can produce a report on headcount, on attrition, on diversity or on org health, working from the HR data it is given. That skill is called people-report, and it ships as part of the human-resources plugin.